**Q: Starburst plugin for Claude: it can update tables too, right?**

No. The Starburst MCP server gives Claude a SQL tool that the Claude marketplace listing describes as secure and read-only, so it is meant for reading data and not for changing it. The name of the tool reflects this. Under its Tools heading, the Starburst listing names exactly one entry:

```
readOnlyQuery
```

No tool for inserting, updating or deleting data appears in the Starburst listing. When Claude works with Starburst through this plugin, `readOnlyQuery` is the one listed tool it has for running SQL.